After a clean result on a practice example, a biotech program manager drafts a slide that presents it as the expected success rate for the company's next three proteins. A scientist on the team asks him to cut that line.

The practice example was the human PD-L1 sample in the binder-gauntlet skill, from the GitHub repository anthropics/life-sciences. Its README limits what a pass shows: it proves the user's tools, their `TOOLS.md` (the file telling Claude how to call each tool on the machine) and their reading of the rubric, the scoring document `rubric.md`. It "is not an accuracy estimate for anything else." The README calls PD-L1 an easy target for structure-based design, because it is a single rigid domain with many public structures and a well-characterised functional face. The slide can report a working setup, but not a forecast.